**Q: Our folks switch to a different model for one hard question, forget about it, and every chat after that uses the same model. Can Claude Desktop on 3P reset them each time?**

It can, with `alwaysStartWithDefaultModel`. This managed-configuration key in Claude Desktop on 3P (third-party) is a boolean, shown as "Always start with the default model" and available since version 2.110.0. When it is on, each new conversation or task begins on the default model and effort instead of the user's last choice. The default model is the first entry in `inferenceModels`, or the first one in the picker if that key is not set.

```json
{"alwaysStartWithDefaultModel": true}
```

The key controls the starting point only. Users can change both the model and the effort once they have started.